Seventeen tools make up one Claude marketplace connector for reading data from 60+ EVM chains. Most of them, 15 in all, share the prefix `get_`, for example `get_logs`, `get_gas_oracle` and `get_native_balance`. Only `resolve_ens_name` and `render_etherscan_widget` fall outside that naming pattern. The connector that lists this set is Etherscan.